A meeting-notes tool appends big transcript chunks to one running conversation on Claude Haiku 5.5, and its developer wants every prompt to stay under 100,000 tokens, where long context prices begin. Setting the summarizing threshold just below 100,000 looks natural, but it leaves too little margin.

With compaction at a token threshold on the Messages API, the trigger isn't a ceiling. Compaction runs once a prompt has already reached the trigger, and the summary is written from that prompt plus 44 tokens. In Anthropic's Claude Haiku 5.5 test, which added 10,000 tokens with each user turn, that total was up to 7,269 tokens over the trigger. A trigger of 90,000 kept the largest prompt at 97,269 tokens, still below 100,000. The developer should leave headroom for the overshoot, and check it against the tool's own chunk sizes.